Amara is a graduate student prototyping a microscope image viewer. Her server runs on her own laptop over stdio and connects to Claude Desktop. After she copied a metadata setting from a colleague's hosted project, Claude began showing an error instead of the viewer.

The viewer is an MCP App, and the copied setting is `_meta.ui.domain`, which lets conversations share one sandbox origin. Claude validates it against a SHA-256 hash of the connector URL. A local stdio server has no URL to hash, so `ui.domain` isn't available for local connectors and validation fails.

Amara has two fixes. She can remove the `ui.domain` field and keep working locally. Or, if the viewer runs its own OAuth flow and so needs the shared origin, she can deploy the server as a remote connector and compute the value from that connector's exact URL.